# How to prepare a Claude Code session for Binder Gauntlet

Binder Gauntlet is a skill in Anthropic's `anthropics/life-sciences` repository for designing and checking de novo miniprotein binders. These steps prepare a first run.

**1. Confirm access.** The Binder Gauntlet guide sets four conditions. Your organisation is approved under the program, you belong to the group that holds the grant, the program's model appears in the model selector on your surface, and your declared use case covers the work. Run `/status` in Claude Code to confirm the organisation, then select the program's model with `/model <id>`.

**2. Check the machine.** It must run Claude Code and have one modern data-centre GPU with at least 40 GB of memory, about 8 to 24 CPU cores, and 100 GB of disk for model weights and intermediate files. A smaller card works with smaller batches, but the run takes longer.

**3. Install the skill** in Claude Code:

```
/plugin marketplace add anthropics/life-sciences
/plugin install binder-gauntlet@life-sciences
```

Ask "which skills do you have?" and confirm that `binder-gauntlet` is on the list.

**4. Clone the repository, copy the template and run the self-test once:**

```bash
git clone https://github.com/anthropics/life-sciences ~/life-sciences
mkdir ~/binder-run && cd ~/binder-run
cp ~/life-sciences/binder-gauntlet/TOOLS.md.example TOOLS.md
python3 ~/life-sciences/binder-gauntlet/scripts/sequence_profile.py --self-test
```

**5. Fill in `TOOLS.md`.** Keep it to one page that states where the GPU work runs, how to call each tool, where the weights are and how much GPU memory each tool needs. In the Binder Gauntlet workflow, Claude reads this file first and writes every tool call from it.